An engineer on support rotation, Dev, wrote up a failed-import bug by opening with three paragraphs on its root cause. His manager says customers will neither find it nor finish it.

Guidance for troubleshooting articles in the `/kb-article` skill, from the customer-support plugin in Anthropic's knowledge-work-plugins repository, points to the changes. Lead with symptoms, not causes, because customers search for what they see. Provide multiple solutions when possible, with the most likely fix first. Include a "Still having issues?" section that points to support. When the root cause is complex, keep the customer-facing explanation simple. Dev's revision would open with what the customer observes during the import, shrink the cause to a short plain explanation, order the fixes by likelihood and end by saying how to reach support.